**One-command check of US routing for Claude on Bedrock**

Confirming from the command line that a US regional Claude model answers on Amazon Bedrock (`bedrock-runtime`) needs two values that agree: an AWS region and a model ID prefix covering it. In the `ant` CLI, the model ID `us.anthropic.claude-opus-5-6` goes to `--model`. The region `us-west-2` is set for that single command by placing an environment variable in front of it, and that variable is `ANTHROPIC_BEDROCK_REGION`:

```bash
ANTHROPIC_BEDROCK_REGION=us-west-2 ant messages create \
  --model us.anthropic.claude-opus-5-6 \
  --max-tokens 1024 \
  --message '{role: user, content: "Suggest a name for a cat"}'
```

Changing `us.` to `global.` sends the same message to the global endpoint.